**Q: Is there a "warn" or "ignore" value for Claude's `block_binding` mismatch option? I also keep forgetting the key's spelling.**

There are only two values, `"error"` and `"drop_block"`. The key is `prefix_mismatch_behavior`, nested inside `thinking.block_binding`, and it must be written exactly that way. It controls what the Claude API does on models with preserved thinking, such as Claude Fable 5.2, when a replayed `thinking` block no longer matches the conversation before it. `"error"` fails the request, and `"drop_block"` loses the reasoning after the edit point.

```json
"thinking": {"type": "adaptive", "block_binding": {"prefix_mismatch_behavior": "error"}}
```

The field needs the `thinking-binding-controls-2026-08-01` beta header. If you only want a report, send that header without the field: requests that get no error then list failing blocks as `thinking_mismatch_allowed` entries.